The maintainer of a farm irrigation planner built on Claude likes to see a log line for anything that touches her Azure resources. She is about to let Anthropic use a key from a freshly created vault, and her rough plan is to open the vault's logs afterward to see when the key was used.

That plan works only if the vault has been set up to record the activity. With customer-managed encryption keys (CMEK), where the customer's own key in Azure Key Vault is put to use in Claude Platform or Claude Enterprise, the vault needs a diagnostic setting for the `AuditEvent` log category. Without one, Anthropic's key operations leave no audit trail, and she would have nothing to read.

The diagnostic setting is one of the Azure prerequisites for CMEK. She should add it for `AuditEvent` before she creates the key and grants Anthropic access.